With `output-300k-2026-03-24`, a beta header for batch requests, the `max_tokens` cap rises to 300,000 on Claude Opus 5.5, 5, 4.8, 4.7 and 4.6 and on Claude Sonnet 5.5 and 5. Claude Opus 5.6 returns an error for batch requests above 128,000 even when the header is present. A workload that needs longer output than 128,000 tokens in a single turn should therefore stay on whichever of those earlier models it runs on now.